**`ANTHROPIC_API_KEY` and `apiKeyHelper` in bare mode**

`ANTHROPIC_API_KEY` is one of two ways to authenticate Claude Code's bare mode (`--bare`) against the Anthropic API; set it in the environment to a key created in the Claude Console. The other way is an `apiKeyHelper` supplied in the `--settings` JSON. Bare mode does not use your claude.ai login, your Console login, or the `CLAUDE_CODE_OAUTH_TOKEN` variable. Amazon Bedrock, Google Cloud's Agent Platform, and Microsoft Foundry are unaffected and keep reading their own provider credentials.